Teleport is a Claude Code command that pulls a cloud session, meaning a Claude Code session running in a cloud sandbox, into your local terminal:

```
/teleport
```

It moves work from the cloud to your machine. For the opposite direction there is the `--cloud` flag, which takes a local task and sends it to run in the cloud.